An elevator-maintenance firm's tablet app needs typed structures for every payload it decodes. Technicians will read troubleshooting steps as Claude Managed Agents generates them, so the developer must model what arrives before the finished message.

On a stream opened with `event_deltas[]=agent.message`, a live preview has two shapes. One event announces the upcoming message's `type` and `id`:

```json
{"type": "event_start", "event": {"type": "agent.message", "id": "sevt_01abc..."}}
```

Events carrying incremental text follow:

```json
{"type": "event_delta", "event_id": "sevt_01abc...", "delta": {"type": "content_delta", "index": 0, "content": {"type": "text", "text": "Here is the summary"}}}
```

The two structures place the identifier differently. It is nested at `event.id` in the announcement and sits at top level as `event_id` in each delta. The text is at `delta.content.text`, and `delta.index` says which content entry it extends. These events are a preview only, and the buffered `agent.message` that follows is the authoritative record.